A rise of about 30 percent in overall team productivity is one outcome reported for a delivery setup in which Claude-based agents and human teams share campaign work. The agents reason over account data and suggest actions, while people keep responsibility for review, approval and execution. Alongside the uplift, senior strategists now spend the majority of their time on strategic and advisory work. The company reporting these results in an Anthropic case study is JAKALA, the Milan-based data and AI firm, and the setup is its hybrid agent model.